# How to rebuild hand-made IAM roles for an EFS bucket on Amazon S3

Use these steps when your own tooling, not CloudFormation or Terraform, created the IAM roles that give Anthropic access to your bucket, and something has removed that access. They apply to customer-owned storage on Amazon S3 with Enterprise Frontier Safeguards (EFS), which is in beta.

1. **Find the file from the Connect storage dialog.** It contains the trust policies and permissions that the roles need. If nobody kept it, contact your Anthropic account team.
2. **Look at the role names.** Roles with fixed names, such as `anthropic-efs-ingest`, must come back as that same setup. The file you deployed is the reference, and the setup must not move to a different setup file.
3. **Create the roles again.** Give them the names they had before, and apply the trust policies and permissions from the file.
4. **Report the outage.** Once Anthropic has been unable to write for more than about an hour, tell your Anthropic account team immediately, even if the rebuild is unfinished. Tell them again when the bucket works.
5. **Expect a recovery step.** After the bucket is restored, Anthropic has to run a recovery, which can fail.

Speed matters because the Sealed Safety Data meant for the bucket has nowhere else to go. Anthropic retries its writes only for a limited time and doesn't redirect the data to Anthropic-managed storage. On Claude Platform, anything not recovered is deleted about 72 hours after it was sent. The window can be shorter on Claude Platform on AWS, where you should alert the account team as soon as you notice the failure.